# Troubleshooting: reaching the MCP project in "Claude on Google Cloud" without a Claude API key

**Situation.** You are taking the Claude Academy course "Claude on Google Cloud." You have a Google Cloud account with Agent Platform access and assumed that it was the only access you needed. Now you have arrived at the project in the Model Context Protocol (MCP) section, and you have no Claude API key.

**Cause.** That project makes its calls directly to the Claude API. For this reason the course asks for a Claude API key in addition to the Google Cloud account, even though its subject is using Claude on Google Cloud.

**Fix.** Get a Claude API key, and keep your Google Cloud account too, because the course lists both.

**What depends on it.** The key lets you do the project that belongs to the MCP material. The course presents MCP as the protocol for building modular AI applications. Its MCP section teaches you to create custom tools, resources and prompt templates, to implement MCP servers and clients, and to handle the full integration lifecycle.

**Prevention.** Compare what you have against the complete prerequisite list before starting:

| Prerequisite | Requirement |
|---|---|
| Python programming | Proficiency |
| Handling JSON data | Basic knowledge |
| Google Cloud account | Must have Agent Platform access |
| Claude API key | Needed alongside the Google Cloud account |